**Unassigned usage and the December 15, 2026 cutoff**

Unassigned usage is usage that had no project when it occurred. In reports by project from Claude Platform's Usage and Cost Analytics API (beta header `analytics-usage-cost-2026-08-24`), it stays in the rows with no project unless it's from before December 15, 2026 (UTC). Older unassigned usage can be listed under the project that its session had when the data was last calculated. That happens only if the project's ID starts with `claude_proj_`. Otherwise, the older usage is in the rows with no project too.